**`AnthropicAWS` and its counterparts under `2026-10-21`**

`AnthropicAWS` is the AWS client in the Anthropic Python SDK. For Claude API version `2026-10-21` it sends its `api_key`, or the value of `ANTHROPIC_AWS_API_KEY`, as `Authorization: Bearer <key>` instead of in `X-Api-Key`. The equivalents in other languages make the same move: `@anthropic-ai/aws-sdk` in TypeScript, `aws.ClientConfig` in Go, `Anthropic\Aws\Client` in PHP, `Anthropic::AWSClient` in Ruby, and `AwsClientOptions` in C#. For C#, it applies to the `Anthropic.Aws` release that depends on v13 of `Anthropic`. Java has nothing to switch, because `apiKey` on its `AwsBackend` builder was already a bearer token.